**Telling user-created from service-created Claude Code sessions**

A subject that begins with `user:` means a person in your organization started the session, and the full value `user:<id>` is their Anthropic user ID. A subject in the form `agent:<id>` means your organization's service identity started it instead. Services that verify tokens from Claude Code self-hosted environments (public beta, available on Team and Enterprise plans) find this value in `act.sub`, the outermost subject of the `act` delegation chain inside the JWT held in `CLAUDE_CODE_SESSION_ACCESS_TOKEN`.